A web page that Claude opened keeps failing to submit a form to a Google host, and Lena, the admin, has confirmed Claude doesn't need its Google login on that host. She wants requests there to go out without it.

In Claude Tag, allowing a host without a credential starts with taking it off the Google Cloud identity's connection. Lena opens the connection's **Edit connection** dialog and removes the host from **Allowed hosts**. If a wildcard such as `*.googleapis.com` covers the host, she replaces it with the hosts where Claude needs the identity. If no host would remain, she removes the connection instead. She repeats this for every other connection and connector in the channel that covers the host, then adds the host as an allowed domain.

On a shared host whose paths don't name her own bucket or project, this lets Claude send data to other Google customers' projects.